The Activity Feed is the shared stream of organization events in Anthropic's Compliance API, served at `GET /v1/compliance/activities`. You can retrieve it, filter it, and paginate through it. Both key types are supported, a Compliance Access Key and an Admin API key, as long as the key carries the `read:compliance_activities` scope. A successful response holds `data` (an array of `Activity` records), `has_more`, `first_id`, and `last_id`.